**Lab exercise: break the cache on purpose (Python SDK)**

*Goal.* See how cache diagnostics on the Claude API reports a changed prompt prefix, using claude-opus-5-6.

*Background.* Prompt caching lowers latency and cost only while the beginning of a prompt stays byte-for-byte identical to a recent request. A timestamp in the system prompt, reordered tools or an edited earlier message can each invalidate the cache silently.

*Starting code.* Turn 1 passes `None` because nothing precedes it; turn 2 passes the first response's `id`.

```python
client = anthropic.Anthropic()
SYSTEM = "You review contracts. <document>...</document>"
first = {"role": "user", "content": "List the parties."}

r1 = client.beta.messages.create(
    model="claude-opus-5-6",
    max_tokens=1024,
    cache_control={"type": "ephemeral"},
    system=SYSTEM,
    messages=[first],
    diagnostics={"previous_message_id": None},
)

r2 = client.beta.messages.create(
    model="claude-opus-5-6",
    max_tokens=1024,
    cache_control={"type": "ephemeral"},
    system=SYSTEM,
    messages=[
        first,
        {"role": "assistant", "content": r1.content},
        {"role": "user", "content": "List the deadlines."},
    ],
    diagnostics={"previous_message_id": r1.id},
)

d = r2.diagnostics
if d is None:
    print("no divergence")
elif d.cache_miss_reason is None:
    print("pending")
else:
    print(d.cache_miss_reason.type)
```

*Tasks.*

1. Run the code unchanged. On a turn that referenced a previous response, `r2.diagnostics` being `None` means that no divergence was detected.
2. In the second call only, append the current time to `SYSTEM`. Record the value of `cache_miss_reason.type`, which gives the cache miss reason.
3. Restore `SYSTEM`, reword the first user message in the second call, and compare the printed value with task 2.
4. Add a third turn. It should reference `r2.id`, since each later turn passes the `id` of the response immediately before it.

*Note.* If "pending" prints, the comparison had not finished. That outcome is neither a match nor a mismatch.